Level 0 is the bottom rung of Anthropic's Claude Cowork maturity model, a five-level ladder of adoption. At this level a person uses Cowork as a chat Q&A: they connect Slack or Drive, ask a question and get an answer. Anthropic's example request for Level 0 is "Summarize what was decided in #project-atlas this week," which asks for a recap of the week's decisions in a Slack channel.